An independent perfumer sells six scents and wants each product page to feel different. Her developer generates the pages with Claude Opus 4.6 and checks the stylesheets: Roboto, Inter, a system font stack, and Space Grotesk three times.

All four appear by name in Anthropic's sample `<frontend_aesthetics>` system prompt, a snippet for encouraging better frontend design. Its avoid list includes this entry:

```text
- Overused font families (Inter, Roboto, Arial, system fonts)
```

Space Grotesk is handled in the closing lines, which give it as an example of the common choices that Claude still converges on across generations. The snippet also says what to pick:

```text
- Typography: Choose fonts that are beautiful, unique, and interesting. Avoid generic
fonts like Arial and Inter; opt instead for distinctive choices that elevate the
frontend's aesthetics.
```

Placing the full snippet in the system prompt gives the model the positive goal and both warnings together.